**Is there an endpoint where Claude models describe themselves, or do I have to scrape a web page?**

No scraping is needed, because the Claude Models API serves exactly that. The Python and TypeScript SDKs offer two methods with identical names: `client.models.retrieve` fetches one model by ID, and `client.models.list` walks through all of them. Without an SDK, use raw HTTP under `https://api.anthropic.com/v1/models/`, for instance `https://api.anthropic.com/v1/models/claude-opus-4-8`.

A model's record holds its `id`, its `display_name`, the context window in `max_input_tokens`, the output limit in `max_tokens`, and a `capabilities` object covering features such as vision, thinking, effort and structured outputs. In Python:

```python
m = client.models.retrieve("claude-opus-4-8")
print(m.id, m.display_name, m.max_input_tokens, m.max_tokens)
```